**Viewing or changing a workspace's rate limits in Rust**

Changing one rate limit of a workspace takes a `POST` to `/v1/organizations/workspaces/{workspace_id}/rate_limits/{rate_limit_id}`, and the answer is a `WorkspaceRateLimit`. Seeing the limits of that workspace takes a `GET` on `/v1/organizations/workspaces/{workspace_id}/rate_limits`, which is answered with `Page<WorkspaceRateLimit>`. Those two operations are all that the Anthropic Rust SDK provides for workspace rate limits. They are `update(RateLimitUpdateParams)` and `list(RateLimitListParams)`, both on `client.organization().workspaces().rate_limits()`.

```rust
// RateLimitUpdateParams -> WorkspaceRateLimit
client.organization().workspaces().rate_limits().update(update_params).await
```